**Q: Is there anything between high and max effort in Claude Code? I'm on Opus 4.7 and want a step in the middle.**

Yes. Claude Code 2.1.111 (April 16, 2026) added an effort level called `xhigh` for Claude Opus 4.7, placed between `high` and `max`. Effort is the setting that trades speed against intelligence. That release offered three ways to choose `xhigh`: the `/effort` command inside a session, the `--effort` flag, and the model picker.

Check which model is active before you rely on it. In 2.1.111 the level was specific to Opus 4.7, and other models fell back to `high`. Run `claude --version` to see whether your install is 2.1.111 or later.